**Q: We connect Claude Desktop straight to Amazon Bedrock, no proxy and no custom base URL. Our old rollout config has `toolSearchEnabled` in it. Do we still need that?**

Not from Claude Desktop 1.49585.0. On Claude API, Google Cloud's Agent Platform, Amazon Bedrock, and Amazon Bedrock Mantle deployments with no custom base URL, MCP tool search is on by default from that version, and `toolSearchEnabled` isn't needed. Tool search loads MCP tool schemas on demand instead of inlining them all into the context window. These versions also leave Claude Code's experimental beta features on for those providers.

On earlier app versions of Claude Desktop on 3P (third-party deployments), the same providers have tool search off by default, and `toolSearchEnabled` turns it on.